Diego, a site reliability engineer, has an internal load balancer ready and must decide where it sends traffic and which URL it polls to see whether a container is up. The containers run Claude apps gateway, the private endpoint that relays Claude Code requests to Amazon Bedrock, on ECS Fargate.

The gateway container listens on port 8080 and answers health checks at `/readyz`. Anthropic's worked AWS example, which shows how the pieces fit and is not a supported production deployment, creates the target group of the Application Load Balancer (ALB) with the HTTP protocol and IP targets:

```bash
TG_ARN="$(aws elbv2 create-target-group --name claude-gateway \
  --protocol HTTP --port 8080 --vpc-id "$VPC_ID" --target-type ip \
  --health-check-path /readyz \
  --query 'TargetGroups[0].TargetGroupArn' --output text)"
```

Diego keeps `$TG_ARN`, because the HTTPS listener on port 443 forwards to this target group and the ECS service references it too.